`create_before_destroy = true` belongs in the `lifecycle` block of an `anthropic_service_account` that a federation rule targets. In the Anthropic Terraform provider, a rename replaces the account, and the Claude API refuses to archive the old account while a rule still points at it.

```hcl
resource "anthropic_service_account" "ci" {
  name        = "research-ci"
  description = "Deploys the research team's agents from CI."

  lifecycle {
    create_before_destroy = true
  }
}
```